**Can the Orion plugin for Claude help me decide who to contact next, or does it just show me a list of deals?**

It goes further than listing them. Orion says the plugin gives a read on your opportunity pipeline, covering where opportunities stand, which ones have stalled and which are close. Alongside that overview, it produces a prioritized list of prospects and clients worth reaching out to next, so existing clients are included as well as prospective ones. The plugin connects Claude to Redtail, Orion's CRM, and to Orion Connect, Orion's portfolio accounting solution, and its tools include redtail_search_opportunities.